A Claude Team plan's shared usage limit, daily or weekly, caps the total usage of the whole team. Once it is reached, what happens next depends on usage credits, the pay-as-you-go option for continuing past plan limits. If usage credits are turned on, members continue working on them. If they are not turned on, members need to wait until the shared limit resets.